**My rules.json for the TRES Finance ERP skill just has a UUID string for each account. Does upsertRule accept that, or does it need more?**

It needs an object for each account. The tres-erp-rule-suggestions skill, which builds ERP accounting rules on Tres Finance, turns an entry like `accounts.inventory_account: "uuid"` into `accounts.inventory` with a name, value and type, filled in from `erp.allAccounts`:

```json
"inventory": {"name": "Digital Assets", "value": "uuid", "type": "asset"}
```

The remaining account fields get the same enrichment and a new key. `income_account` becomes `income`, `expense_account` becomes `expense`, `fee_account` becomes `fee`, `gain_account` becomes `gain` and `loss_account` becomes `loss`. The last one also switches to camel case: `unrealized_gain_loss_account` is sent as `unrealizedGainLoss`.